**A one-day file and its expiry timestamp**

Surf forecasts go stale fast, so a beach-conditions bot needs each bulletin for a single day and should display when it lapses. An older script sometimes got no expiry information back at all.

The Claude Platform Files API handles both needs at upload. In Python, `expires_in_seconds=86400` makes the file expire 86,400 seconds after upload, and `expires_at` on the result gives the expiry time:

```python
from pathlib import Path

temporary = client.files.upload(
    file=Path("report.pdf"),
    expires_in_seconds=86400,
)
print(temporary.expires_at)
```

The older script's gaps match the beta behavior: requests that send the `files-api-2025-04-14` header get `expires_at` back only when an expiry is set. `client.files` with no beta header always returns it, as `None` for a file with no expiry. That form needs SDK 0.124.0 or later. The expiry can't be changed afterward, messages referencing an expired file fail, and expiry isn't guaranteed deletion.